**An earlier mod stops your settings hook from running**

Sometimes a Claude Code mod's setting doesn't apply because a mod ahead of it in the order answered the settings request and your `settings.read` hook never ran for that read. The remedy is turning off the earlier mod, or having your administrator do so when your organization deployed it. To identify it, search the debug log for a mod name followed by `answered settings.read without next()`, and confirm that this mod really does run before yours.